# How to confirm that a Claude Tag connector saved

A connector gives Claude its own credential for one of your tools, such as a Datadog API key or a warehouse service account, so that Claude can act in that tool from Slack channels. Adding one requires the **Owner** role or the **Claude Tag Admin** permission in your Claude organization. Connectors are managed in **Organization settings > Claude Tag** under **Claude's access**, which shows only after the **Enable Claude Tag in Slack** switch is on.

Run these checks after adding a connector.

1. **Find it in the list.** Open the **Claude's connectors** tab. A saved connector is listed under one of two headings, **Services** or **Custom hosts**.

2. **Read the Access from table.** Open the connector's page. The **Access from** table names each credential along with the hosts that the credential is sent to. Compare those hosts with the ones Claude needs to reach.

3. **Check the Used at column.** This column of the same table shows where each credential applies. Confirm that it covers the place where your team expects to use the tool.

4. **Look for a Not enabled label.** This status means the credential has been stored but no allow rule sends it yet, which leaves Claude unable to use it.

5. **Enable the credential if it carries that label.** Click **Enable** next to the credential and confirm. Claude can then reach the credential's hosts with it.

Steps 4 and 5 matter because storage and use are separate: a credential can be saved and still be unavailable to Claude until it is enabled.